Connecting a sync source to a Claude project's knowledge base, reconfiguring it and disconnecting it are three distinct events in the compliance activity list that the Claude API returns from `GET /v1/compliance/activities`. The connection is named `claude_project_sync_source_created`. A configuration change is named `claude_project_sync_source_updated`, and the disconnection is named `claude_project_sync_source_deleted`.